**I have `DO_NOT_TRACK` set and my Claude Code sessions ignore our org's Remote Control default. Is that a bug?**

It's expected. When only `DISABLE_TELEMETRY` or `DO_NOT_TRACK` is set, sessions don't auto-connect to Remote Control by way of your organization's admin default or Claude Code's own default. You have to opt in yourself.

First confirm that your Claude Code version meets the requirement for these variables. Next, find out whether your organization requires Trusted Devices. If it doesn't, run `/config` and turn on **Enable Remote Control for all sessions**. If it does, Remote Control is unavailable while either variable is set.

Should something else be blocking Remote Control, such as `CLAUDE_CODE_DISABLE_FEATURE_FLAGS` or an LLM gateway, review the Remote Control requirements first.